**`claude plugin validate`**

`claude plugin validate <path>` checks a Claude Code plugin or a marketplace, the catalog that plugins are installed from. It runs in the shell, and the in-session equivalent is `/plugin validate <path>`.

```shell
claude plugin validate <path>
```

When the check turns up errors, the command prints `Found N errors` and `Validation failed`, then exits with code 1. Fix a problem, rerun the command, and keep repeating until no errors are printed.